**Counting tokens on just the new messages in my continue request gives a tiny number. How do I get the real size of a threaded chat?**

Count everything yourself. Message threads on the Messages API (beta header `message-threads-2026-08-12`) don't support token counting, so you can't hand over `thread` and a `previous_message_id` and have the stored conversation measured. Take the full conversation from your own copy, add the `system` and `tools` that you sent on the create request, and count that without `thread`. A continue request carries only the messages since the previous response and omits `system` and `tools`, which explains your low figure. The history you use for counting is the same copy you keep for replaying a thread after a 404 `thread_not_found`.